An epidemiologist pooling results from several trials would like the participant-level records from one of them. If that trial's protocol was written with the clinical-trial-protocol skill from Anthropic's life-sciences repository, its data-sharing policy describes his route. Deidentified individual participant data (IPD) may be available upon reasonable request, and access is for qualified researchers. The data opens after publication of the primary manuscript, typically 6-12 months after publication. He must submit his request to the sponsor, and a data use agreement is required. The stated purposes are meta-analyses and secondary analyses, and the requester must specify a research question. His pooled study fits the first purpose, so he would write out his question, confirm that the primary paper has appeared, and send the request to the sponsor. The policy says data "may" be available, which is not a guarantee.